In Cowork, letting Claude approve its own actions following a safety check is the "Auto" permission mode, and letting Claude act with no request for approval is the "Act without asking" mode. When either is disabled for an organization, members lose that option. The Claude Compliance API feed at `GET /v1/compliance/activities` shows the self-approval toggle as `org_cowork_auto_mode_enabled` or `org_cowork_auto_mode_disabled`, and the no-approval toggle as `org_cowork_act_without_asking_mode_enabled` or `org_cowork_act_without_asking_mode_disabled`.